**Q: How do I get the normal colors back in the Claude Desktop app's Code tab after trying a Claude Code colors mod?**

Take three steps, in this order:

1. Turn off the mod. Do this first, because a mod that's still on can set its colors again. Depending on where the mod came from, move its directory out of the session's mods folder or out of `~/.claude/skills/`, or disable or uninstall its plugin from **Manage plugins**.
2. Start a new local session in the Code tab.
3. If the colors are still there, open **Settings** from the Code tab, search for `code appearance`, open the result, and select **Remove colors**.

The third step is only for colors that stay after the first two.